Agent Approval Check, from anthropics/claude-code-action, runs on `pull_request_target` and `issue_comment` because these triggers take the workflow file from the base or default branch, so the PR under review cannot edit the check. `pull_request_review` runs from the merge ref and lacks this property, so the example workflow omits it. The tamper-resistance assumes the workflow file is itself protected. Anyone who can push workflow changes to the default branch can spoof any required status check, so `.github/workflows/` should be protected through branch protection or CODEOWNERS.